**Writing a runbook for swapping out our tunnel token. We use Workload Identity Federation and Compose. Order of operations?**

For MCP tunnels on Claude Platform (research preview) with programmatic access, work from `mcp-tunnel/`. Begin by incrementing `--token-version` in the `setup` service command in `docker-compose.yaml`. Next, export the Workload Identity Federation identifiers and a newly minted OIDC JWT. Then re-run the setup component, load the new token and bring cloudflared up with it.

```bash
# First: --token-version=1 becomes --token-version=2 in docker-compose.yaml
export ANTHROPIC_FEDERATION_RULE_ID=fdrl_...
export ANTHROPIC_ORGANIZATION_ID=00000000-0000-0000-0000-000000000000
export ANTHROPIC_IDENTITY_TOKEN=...

docker compose run --rm setup

export TUNNEL_TOKEN=$(sudo cat data/tunnel-token)
docker compose up -d cloudflared
```

Add `TUNNEL_ID` only if you set it during install, and `ANTHROPIC_WORKSPACE_ID` if your federation rule is workspace-scoped.